At month end, an accounts payable specialist at a retail chain gets an email from a law firm asking about a bill it sent. The bill is held in Brightflag, which calls itself an AI-powered Enterprise Legal Management platform, and she wonders whether she can work with bills like this from inside Claude. The Brightflag plugin for Claude, listed in the Claude marketplace, includes four tools for invoices:

```
search_invoices
get_invoice
get_invoice_review
get_invoice_workflow
```

One is a search tool and three are "get" tools, named for the invoice itself, its review and its workflow. These four sit among the eighteen tools the plugin lists, which together let users interact with matter, vendor and spend data within Claude. She adds the plugin with the "Add to Claude" button on the Brightflag marketplace page.